**Which model does a Claude Agent SDK session use if I never set one, and how do I switch to something cheaper?**

A new session starts on Claude Code's default model unless something else selects one. Three things can: the `model` option, your settings, or your environment. Leaving `model` out of your code therefore doesn't guarantee the default, since a settings file or the environment may already choose a model.

Set `model` to pin a specific model, or to pick a smaller one when you want a faster, cheaper agent. It accepts a model alias or a full model name, and the option has the same name in TypeScript and Python:

```python
options = ClaudeAgentOptions(model="claude-sonnet-5")
```